Aisha writes an automated check that adds up per-person spend for a skill and compares it with the skill's overall figure. The check keeps failing, with the per-person total a little lower.

Her data comes from the Claude API's Get Skill Usage endpoint (beta; Claude Enterprise plan; API key with the `read:analytics` scope):

```
GET /v1/organizations/analytics/skills?date=2026-08-04&group_by[]=user_id
```

With `group_by[]=user_id`, each row's `estimated_overage_spend` is that user's own attributed spend. On any `group_by[]` or `filter[]` request, however, both `estimated_overage_spend` and `attributed_list_price` can total below the ungrouped value for the same skill and the same date or range. Spend attributed to a member–skill pair with no counted usage on that day is excluded from those cuts. Aisha's check should allow a lower grouped total, and she should take the skill's overall figure from the ungrouped request.